Joining a new team, Oluwaseun hears colleagues mention Claude Code shortcuts he has never seen, and he starts a text file of the ones he overhears.

He can drop the file. In Claude Code, a command is any input starting with `/`, and typing `/` on an empty prompt shows every command available in his setup, including custom, plugin and MCP-provided ones. `/help` also lists the available commands. A few commands vary by platform and plan, so his list may differ from someone else's.

Built-in commands control the session, while the team's custom ones are skills, packaged instructions for a workflow, defined at this path:

```
.claude/skills/<name>/SKILL.md
```

If he finds older definitions under `.claude/commands/`, that legacy path still works.